**I've been running the telemetry destination test in a tight loop while tweaking our collector config, and some calls come back 429. What's the limit?**

Leave 10 seconds between tests of the same destination. The Claude API's beta Test a Telemetry Destination endpoint, `POST /v1/organizations/telemetry_destinations/{destination_id}/test`, may answer a request with status 429 when it arrives sooner than that after the previous test of that destination.

Add a pause of 10 seconds to your loop between calls for one destination ID. A 429 comes from the Claude API because you tested too soon. A delivery problem looks different: it arrives as HTTP 200 with a `result` of type `failure`.